Before pitching an automated coding assistant to her director, an engineering manager at a furniture retailer wants to know what stands behind Anthropic's DeepSWE figures for Claude models, so that her own trial can be laid out the same way.

DeepSWE holds 113 original long-horizon engineering tasks written in five languages, and program-based verifiers check the solutions. Anthropic's cost per task on it is a run's total cost divided by 113, so every task counts in the divisor whether or not it was solved.

The single-model effort sweeps, which run one model at several effort levels, carry two caveats. Each is a single run, and each is priced from token counts, a cache-aware approximation. To get a comparable number from her trial, she divides the run's total by all the tasks in her set.